**My IDE can't resolve the MCP classes for Claude Managed Agents. I guessed they'd be with the session classes, since sessions are what run the agent, but that import fails. Where do they live in anthropic-java?**

Both MCP classes sit in the agents package, `com.anthropic.models.beta.agents`, and both are used when you build the agent:

```java
import com.anthropic.models.beta.agents.BetaManagedAgentsMcpToolsetParams;
import com.anthropic.models.beta.agents.BetaManagedAgentsUrlMcpServerParams;
```

`BetaManagedAgentsUrlMcpServerParams` describes the server, and its builder takes `name` and `url`. `BetaManagedAgentsMcpToolsetParams` describes the toolset for that server, and its builder takes `mcpServerName`, which holds the name you gave the server. Pass the first to `addMcpServer` and the second to `addTool` on `AgentCreateParams.builder()`.